After a user approves Zoom access, the browser lands back on a sales team's internal meeting dashboard. The engineer maintaining it wants to know in what order his server should handle that return trip.

The Zoom plugin's state + PKCE example (partner-built, in Anthropic's knowledge-work-plugins repository) handles it in a `/callback` route with three steps. It first compares the returned `state` with `req.session.oauthState`; a mismatch signals Cross-Site Request Forgery, so it responds with HTTP 403 "CSRF detected". Otherwise it exchanges the authorization code together with the stored `code_verifier`, the PKCE value that guards against code interception, for tokens. Finally it deletes both session values.

```javascript
app.get('/callback', async (req, res) => {
  const { code, state } = req.query;

  if (state !== req.session.oauthState) {
    return res.status(403).send('CSRF detected');
  }

  const code_verifier = req.session.pkceVerifier;
  const tokens = await exchangeCode(code, code_verifier);

  delete req.session.oauthState;
  delete req.session.pkceVerifier;
});
```